**What happens to people when I remove a role?**

*We have an old custom role on Claude Enterprise that I'd like to clean up. How do I get rid of it, and will members keep what it gave them?*

Click the menu button on the custom role in Organization settings > Roles and select "Delete role." Deleting it removes its permissions from every group it was assigned to.

Members of those groups lose the permissions that the role granted, unless another role in their chain grants the same ones. Say the old role granted web search and Cowork, and a member's other role grants web search only: after the deletion, that member keeps web search and loses Cowork.